**Q: Which helper functions does the S&P Global tear-sheet skill ship, and what library do they use?**

There are five component functions in the tear-sheet skill of the S&P Global plugin (repository anthropics/financial-services). Each one produces a piece of the Word document:

- `createHeaderBanner(companyName, leftFields, rightFields)` builds the company banner and its key-value table.
- `createSectionHeader(text)` builds a section title.
- `createTable(headers, rows, options)` builds a data table.
- `createBulletList(items, style)` builds bullet paragraphs.
- `createFooter(date)` builds the document footer.

All five rely on the `docx` Node library, which the code loads at the top before destructuring classes such as `Paragraph`, `TextRun`, `Table` and `Footer` from it:

```javascript
const docx = require("docx");
```